**Offering an edit action only when a document is open**

Marguerite's notes editor runs in Claude as an MCP App. Its append action makes no sense until a note is loaded, so she has been answering early calls with "nothing is open yet."

App tools, which a view (a rendered instance of the app's UI) registers for Claude to call, can be changed while the view is open. In the MCP Apps SDK for TypeScript, `app.registerTool` (`@modelcontextprotocol/ext-apps` 1.7.0 or later) returns a handle with `enable()`, `disable()`, `update()`, and `remove()`:

```ts
const appendTool = app.registerTool(
  "append_text",
  {
    title: "Append text",
    description: "Append text to the note that is open in this view.",
    inputSchema: z.object({ text: z.string() })
  },
  async ({ text }) => {
    document.querySelector("#note")?.append(text);
    return { content: [{ type: "text", text: "Appended." }] };
  }
);

await app.connect();
appendTool.disable(); // no note is open
// after a note opens:
appendTool.enable();
```

She keeps the handle and toggles the tool as notes open and close. To add another tool after `connect()`, she calls `app.registerTool` again. App tools aren't available in every organization or conversation.